**Why can't I reuse a fallback credit token from a message thread?**

*I believed a Claude fallback credit token stayed good for any number of retries until its 5 minutes ran out. My second retry was well inside that time and still got rejected.*

The 5 minutes isn't the only limit. In the fallback credit beta, which spares you from paying twice to cache a conversation when you retry a refusal on another model, a token from a message thread works once. Sending it again after it was redeemed produces a 400 `invalid_request_error`:

```text
fallback_credit_token: has already been redeemed; retry without it
```

Remove the token and send the retry without it. Time left in the window doesn't give a spent message thread token another use.